Five to six behavioral questions, each with 2–3 follow-up probes, make up the hiring manager's deep-dive for an invented Senior Product Manager role. The round before it belongs to a recruiter, who checks communication, baseline fit and logistics by asking about the candidate's career narrative, compensation, start date and remote setup. Both rounds are laid out in the sample interview guide from the worked example of the job-post-builder skill, which ships in Anthropic's Small Business plugin.